**`joinSession()` in the Zoom Video SDK for Linux**

`joinSession()` is a method of the `IZoomVideoSDK` object in the Zoom Video SDK for Linux that joins or creates a session. Its argument is a `ZoomVideoSDKSessionContext`, which in the Zoom plugin's example carries a `sessionName`, a `userName` and a JWT `token`. The call returns an `IZoomVideoSDKSession*`.

```cpp
ZoomVideoSDKSessionContext ctx;
ctx.sessionName = "my-session";
ctx.userName = "Bot";
ctx.token = "jwt-token";

IZoomVideoSDKSession* session = video_sdk_obj->joinSession(ctx);
```